Every night, a podcast network wants Claude to write show notes for the day's episode transcripts. Its developer has decided to hand them all over at once but expects the notes to arrive in the reply to that call, as with an ordinary request.

The Message Batches API on Claude Platform works differently, in three steps. First, the system creates a Message Batch, a group holding the Messages API requests that were submitted. Second, it processes the batch asynchronously and handles each request independently. Third, the developer polls for the batch status and retrieves results once processing has ended for all requests.

The nightly job therefore submits one request per transcript, checks the status repeatedly, and downloads the show notes only when the whole batch has ended.